`thinking-display-titles-2026-12-01` fails with a 400 error on any Claude Messages API request from a HIPAA-enabled organization. It is the beta header for thinking titles, the status lines streamed while Claude reasons, and titles are not eligible for HIPAA. Since sending the header is what causes the error, such an organization needs to leave it out and also pick a `thinking.display` value other than `"titles"`.